Worried about output usage, the engineer behind a camera-rental assistant has left attribution switched off. The rental terms run long, and she assumes that every passage echoed back as evidence would count as text Claude generated.

On the Claude Messages API it does not. When the terms are supplied as `search_result` blocks with `"citations": {"enabled": true}`, a text block that draws on them carries citations of type `search_result_location`. Each citation includes `cited_text`, the full text of the block or blocks being cited, and that field is not counted toward output tokens. A long late-return clause appearing in `cited_text` makes the response JSON larger without that field adding to the output token count.

She can turn citations on for the rental terms, keeping in mind that they are disabled by default and that all search results in one request must use the same setting.